**My understanding is that `portfolio-status` only points out a missing hold, and a different skill actually fixes it. Have I got that right?**

Yes. In the litigation-legal plugin of Anthropic's claude-for-legal repository, the `portfolio-status` skill raises the flag "Hold not issued on active litigation," and the `legal-hold` skill is what resolves it. A legal hold is the notice telling custodians to preserve documents and communications potentially relevant to a matter. The work is split between the two skills: the portfolio view spots the gap, and `legal-hold` writes the hold. Its `--issue` mode captures scope, custodians, date range and systems, drafts `legal-hold-v1.docx`, and updates the `legal_hold` fields in the matter log, `_log.yaml`, after showing you the draft and the log diff for confirmation.